Free-form labels are now allowed for "program" on a food bank's Claude projects, and nearly anything the developer sends is accepted. One name, "Summer Meals", keeps being refused, and the developer can't find it in anything the API returns about the key's list.

The explanation lies in how project tags work in the Admin API (beta, header `ce-project-tags-2026-10-09`). The tag key, meaning the label category, was switched from **Predefined values only** to **Any value**. A switched key keeps its list of values, but the API doesn't return that list. Values archived on the list stay refused, and "Summer Meals" had been archived before the switch.

Restoring an archived value isn't an API task. An organization owner does it on the tags page at https://claude.ai/admin-settings/tags, or the developer picks a different name.